On his second week as a clinical study coordinator, Tomás gets stuck on something in Rave EDC, one of the Medidata products his site uses. His senior colleague is away, and he would prefer to ask a question than hunt through the vendor's manuals page by page.

Platform Help is built for this kind of question. It is one of two tools in Medidata's MCP Connector for Claude, and it allows users to query Medidata's platform documentation for answers about Medidata products. Rave EDC is named among them, along with Data Connect and Clinical Data Studio. Those three are given as examples in the Claude marketplace listing, so a question about any of them falls within its scope. Tomás's answer would come from Medidata's own documentation, since that is what Platform Help queries. The connector's other tool, Predictive Site Ranking, handles trial site selection and would not help with this problem.